**What `claude -p` loads at startup**

`claude -p` runs Claude Code with a prompt passed on the command line, for non-interactive use. By default it searches for three kinds of local material when it starts: `CLAUDE.md` files, settings, and MCPs (MCP servers that connect Claude to external tools). The Claude Code TypeScript and Python SDKs do the same search by default. This default is expected to change, since the Claude Code team says a future version will flip it to `--bare`.